**If I leave `body` out of `injection_location` on create, it stays on, right? Both are on by default.**

That default applies only when the whole object is absent. When you create an `environment_variable` credential in a Claude Managed Agents (beta) vault, `injection_location` sets which parts of an outbound request receive the real secret, and there are two cases:

- **Object omitted entirely:** header and body substitution are both enabled.
- **Object provided:** each field you leave out becomes `false`.

So `{"header": true}` produces a header-only credential with `body` off, and `{"body": true}` produces a body-only one with `header` off. To get both locations, either drop the object from the create request or send `{"header": true, "body": true}`. The response reports both resolved values.